Remove Workspace From Service Account does not work on archived workspaces. If the `workspace_id` in `DELETE /v1/organizations/service_accounts/{service_account_id}/workspaces/{workspace_id}` refers to a workspace that has been archived, the Claude API responds with HTTP 400. This differs from the case of a membership that was already removed, where the endpoint returns 200 because removal is idempotent.